**Q: I heard the TRES Finance rollup skill produces an HTML report from a fixed template rather than designing a new one each run. True?**

True. The `tres-rollup-rules` skill in the TRES Finance plugin for Claude Code has Claude write its rule proposals to a standalone `.html` file in the working directory, for example `rollup-rules-proposal.html`, and tell you the path so that you can open it.

The file is built from `references/proposal-html-template.html` verbatim. Claude is to copy the CSS and skeleton as they are and replace only the `<!-- PLACEHOLDER -->` comments with actual data rows, without regenerating the CSS or layout. The skill also asks for compact HTML, with a target of under 4000 tokens of body.